A medical writer has the first five chapters of a trial plan drafted and has just had the chapters on dosing and dropouts generated. He opens the earlier document and cannot find the new text.

It is in a separate file. Step 3 (Clinical Protocol Intervention Details) of Anthropic's clinical-trial-protocol skill, in the anthropics/healthcare repository, tells Claude to create a new file:

```
waypoints/03_protocol_intervention.md
```

This file contains only protocol Sections 6-7, which cover the study intervention and discontinuation or withdrawal, and it runs to about 1,200 lines. Claude generates Section 6, then Section 7, writes both to the new file and confirms that it was created. Focusing on those two sections keeps the output within token limits. The earlier sections live in `waypoints/02_protocol_foundation.md`, the output of Step 2.